**Planning to check our preserved-thinking captures into the repo as regression fixtures. OK?**

Don't commit them, and don't commit an eval set derived from them either. These captures are the raw Claude API request bodies you record to find history edits that invalidate `thinking` blocks on models such as Claude Opus 5.5. They contain real end-user conversations and cannot be redacted, since the check compares bytes. Keep the files outside the repository, or make sure version control ignores them. Run the analysis scripts, `prefix_diff.py` and `drop_block_probe.py`, on a machine that may hold that data. When the migration work is done, delete the captures.